Suspend session deletion (`sessionRetentionHold`) in Claude Desktop on third-party clouds ends on December 17, 2026, and Anthropic's changelog spells out what goes when the idle sessions it kept are deleted. Chats are deleted with their files. Cowork tasks are deleted with their uploads and outputs. Code sessions are deleted with their conversation. Three things stay: uncommitted work in a chosen folder, projects, and memory.